`Foundry\Client`, the Anthropic PHP SDK's client for Microsoft Foundry, and `MantleClient`, its client for Amazon Bedrock, leave refusal retries to the application. Through at least SDK 1.22.0 neither has a `->beta` property. The SDK's automatic client-side fallback, `RefusalFallbackMiddleware`, works by retrying `->beta->messages` calls, so it has nothing to act on with these two clients. Code that uses them checks whether `$message->stopReason === 'refusal'` and, when it is, sends the request again on its own.